If Claude Code's built-in safety check in Claude Desktop on 3P blocks every action it reviews, one possible cause is that the provider refuses the model configured for the check. That model has to be an Anthropic model given by the provider's own ID, and it must also appear in `inferenceModels`, when that key is set, and in any group's model list. Naming Claude Opus 5, Sonnet 5.5 or Opus 5.5 has no effect because those IDs are ignored, and a weaker model may let through what the default would stop. These rules govern the value of `autoModeClassifierModel`.